Count your profiles, the names that sign-ins are stored under, when you wrap up organization administration in the `ant` CLI for the Claude API. Having a second one means going back to the profile that was active earlier, with `ant profile activate default` if that was `default`. This leaves the admin credential on disk until `ant auth logout --profile admin` deletes it. If the profile you signed in under is the only one, keep it from remaining active by removing every profile and credential with `ant auth logout --all`.